While browsing his company's list of code-scanning projects, a platform engineer at a furniture retailer spots several names he has never seen before. A colleague confirms that she had set those projects to private, and both wonder whether something is broken.

What they are seeing is a stated result of the move from the earlier version of Claude Security to the latest version. The Claude changelog entry dated November 23, 2026 says that members with View all projects can now see moved projects that were private. The engineer has View all projects, a permission in Claude Security, so his colleague's projects became visible to him once they moved. The change concerns members who hold that permission and projects that were moved from the retired version.